# How to set the AWS SSO role for Claude Desktop on 3P

Claude Desktop on 3P offers in-app AWS sign-in through IAM Identity Center. The managed-configuration key `inferenceBedrockSsoRoleName`, shown in the app as "AWS SSO role name", is a string available since version 1.6259.0. It names the permission set that lets users run Claude in the AWS account given by `inferenceBedrockSsoAccountId`.

**1. Grant the permission set the right actions.** The actions depend on the service:

* Bedrock: `bedrock:InvokeModel*`
* Claude Platform on AWS: `aws-external-anthropic:CreateInference`, `sts:GetWebIdentityToken` and `sts:TagGetWebIdentityToken`

**2. Deliver the role name.** The key is marked consent required. If you put the value in an MDM profile, the local configuration file or the Enterprise Admin Console, it applies with no approval step. If a bootstrap server returns it, the user has to approve it before it takes effect, unless machine-scoped device management set that server's address. The `trustBootstrapDelivery` key overrides this default.

**3. Prepare remote hosts.** A Code session that runs over SSH on a Linux or macOS host signs in with an AWS profile belonging to that host. The profile must use the same account and role that you configured for the app. Each user creates it on the host with this command:

```bash
aws configure sso --use-device-code
```

The command works without a browser on the host.